**After `/cd` in Claude Code, which parts of the new project's config take effect, and do my old env vars go away?**

From v2.1.246, the new directory's project configuration applies immediately on the move. That includes its project settings with their permission rules and hooks, its skills and subagents, and the plugins its settings enable, except plugins that need an install. Its `.mcp.json` servers apply too, under the same server approval you'd see at startup, along with local-scope MCP servers you registered in that directory.

Environment variables are layered, not swapped. The variables from the previous directory's settings remain in effect, and the new directory's `env` values go on top of them.